**`load_baseline_mismatch`**

`load_baseline_mismatch` is the error code an MCP Inspector load run returns, with exit `1`, when its shape differs from the run saved in the `--load-baseline` file. Shape covers the tool or scenario steps, concurrency, duration, request count, rate, open loop, connections, churn and stages. The Inspector lists every difference it finds and declines to compare figures that mean different things. When both runs are stepped, meaning they run consecutive stages at different load levels, the comparison goes stage by stage.